**I allowed my chats to be used. Does that include dictated ones?**

*Q: I'm on Claude Max and I've let Anthropic use my chats to improve Claude. I figured prompts I speak in the mobile app fall outside that, since voice isn't trained on. Correct?*

A: Only partly. Anthropic doesn't train its models on your voice, but dictation on the Claude mobile apps also produces text: the transcription of what you said. On consumer plans such as Free, Pro and Max, if you have allowed your chats or coding sessions to be used to improve Claude, that transcribed text may be used in accordance with your privacy settings. Since you gave that permission, speaking a prompt doesn't take its text out of scope.